**I set `permissionPrompts: 'none'` but left my `canUseTool` callback in place. Will the callback still get to approve things?**

No. With `permissionPrompts: 'none'`, Claude Code denies the tool calls that would have prompted, and it does so even when `canUseTool` or an MCP prompt tool is also configured. This behavior requires Claude Code v2.1.259 or later.

You can still watch what gets refused. In this mode the TypeScript Agent SDK's `SDKPermissionDeniedMessage` (`type: "system"`, `subtype: "permission_denied"`) reports those would-have-prompted denials together with the ones Claude Code decides on its own. The event leaves out denials decided on the `PreToolUse` hook path and is best-effort, so rely on the result message's `permission_denials` for the authoritative record.